**Internet and cluster DNS startup checks by egress mode**

The startup checks of a self-hosted Claude Managed Agents sandbox on Kubernetes add targets in the `closed` and `gateway` egress modes, and a reachable target keeps the sandbox from starting.

| Destination | Modes | Addresses | TCP ports |
| --- | --- | --- | --- |
| Internet | `closed`, `gateway` | `1.1.1.1`, `2606:4700:4700::1111` | 53, 80, 443 |
| Cluster DNS | `closed` only | Servers in the pod's `/etc/resolv.conf` | 53 |

`egress.mode` in `cma-values.yaml` selects the mode.